A backend job that automates work on the developer's own Zoom account, reaches the API account-wide and needs no end-user interaction calls for Server-to-Server OAuth, abbreviated S2S. Before using it, the developer needs an Account ID along with a Client ID and a Client Secret, three credentials in all. This guidance is given by the partner-built Zoom plugin for Claude, in the OAuth flows guide it carries in the GitHub repository anthropics/knowledge-work-plugins.